**If I delete someone's individual spend limit in Claude Enterprise, are they blocked from spending?**

*I figured no limit record meant a zero budget.*

Deleting doesn't set the cap to zero. When you remove a per-user override with `DELETE /v1/organizations/spend_limits/{spend_limit_id}` in the Spend Limits API, the member returns to whatever they inherit from the hierarchy: their group default, their seat-tier default, or the organization default. Watch the edge case: when none of those levels defines a default, the member ends up unlimited. To see what applies afterward, read `GET /v1/organizations/spend_limits/effective`, where a null `amount` means unlimited and `"0"` means included usage only. With an Enterprise Admin API key, the delete needs `write:spend_limits` and the read needs `read:spend_limits`.